Claude for Work, Claude for Enterprise and Anthropic Console are examples of Anthropic commercial products that let users save conversations with Claude and continue them later. In products of this kind, Anthropic retains both chats and coding sessions in the product. The purpose of keeping them is to provide a consistent product experience. This differs from the Anthropic API, where the standard practice, with some exceptions, is automatic backend deletion of inputs and outputs within 30 days.